Asset Fiat Values, API type `DAILY_ASSET_PRICING`, is a TRES Finance report with hourly asset pricing for a day. The tres-report-advisor skill in the TRES Finance plugin for Claude Code recommends it when a user says pricing looks wrong. The user checks the hourly prices for the asset in question on the relevant day. If Price Source = "manual", someone overrode the price.